**Q: I have hundreds of contracts to get through, so haiku should finish the Claude for Healthcare contracts sweep fastest, shouldn't it?**

It was the slowest of the four models in the skill's README measurements. Haiku took 590 seconds for the 500-document sweep on the one test machine, because weak extraction costs retry rounds and rescue work. Quote rejections triggered retries, and 26% of documents needed rescue by reader agents. It scored 72% on paraphrase recall (catching facts in disguised wording) and 88% on amendment-chain resolution. The README does not recommend haiku for extraction, and it adds that haiku's recall misses are invisible to the rescue pass.